Accepting the terms is not enough for an organization that processes protected health information (PHI). Access goes only to those that don't, whether on Claude Models on Google Cloud (Anthropic managed), Claude Platform on AWS, or Claude Platform, and this stays true with a Business Associate Agreement (BAA) in place with Anthropic. With a BAA, there is also no current availability on Claude Models on Google Cloud (Google managed) or Amazon Bedrock. These restrictions apply to Enterprise Frontier Safeguards (EFS), in beta.